`ListMcpResourcesTool` and `ReadMcpResourceTool` are the Claude Code tools for resources on MCP servers. `ListMcpResourcesTool` lists the resources that connected MCP servers expose. Its list leaves out MCP Apps UI resources, which are pages for a host application to render. `ReadMcpResourceTool` reads one specific MCP resource, identified by its URI.